**I just spotted Ticketmaster in the Claude marketplace. I'm more of a theater and sports person than a music fan, though, and I figure it's only for concerts. Am I right?**

No, it covers more than concerts. According to its listing in the Claude marketplace on claude.com, the Ticketmaster app makes it easy to discover three kinds of upcoming live entertainment: concerts, sports games and theatrical productions. Both of your interests are on that list. The listing also says that the app helps you "find events you love and secure your seats in just a few taps." That wording is the listing's own description of the Ticketmaster app, which it says puts "the world of live entertainment in your hands."